A podcast producer, Hana, records interviews over Zoom and has a developer friend building her a tool. She wants the sound and the written words from each call, and her friend needs a way to request that pair in one setting.

In Zoom's RTMSManager, the recommended option in the Realtime Media Streams (RTMS) quickstart of the Zoom plugin for Claude, that setting is `mediaTypes`. It is a bitmask, a single number in which each media type has its own bit. AUDIO is 1 and TRANSCRIPT is 8. Combining them with the bitwise OR operator gives 9:

```javascript
// Use bitmask: AUDIO(1) | TRANSCRIPT(8) = 9
mediaTypes: RTMSManager.MEDIA.AUDIO | RTMSManager.MEDIA.TRANSCRIPT,
```

This line goes in the object passed to `RTMSManager.init`, and its value of 9 selects audio plus transcript, which is the pair Hana asked for.